# How to build a code link for a `/code-review` inline comment

The code-review plugin in the `anthropics/claude-plugins-official` GitHub repository provides a `/code-review` command that reviews a pull request. When it runs with `--comment` and finds issues, Claude posts inline comments, which are comments attached to the code under review. The command tells Claude to follow one link format precisely whenever such a comment links to code, since the Markdown preview will otherwise fail to render correctly. Its model link is:

```
https://github.com/anthropics/claude-code/blob/c21d3c10bc8e898b7ac1a2d745bdc9bc4e423afe/package.json#L10-L15
```

Assemble a link in this order:

1. **Start with the repository.** The repository name has to match the repository whose pull request is being reviewed.
2. **Add the commit.** After `blob/`, write the full git sha, the identifier of the commit, as literal text. A link such as `https://github.com/owner/repo/blob/$(git rev-parse HEAD)/foo/bar` will not work, because the comment is rendered directly in Markdown.
3. **Add the file path and a `#` sign.** The `#` comes right after the file name.
4. **Choose the lines.** Center the range on the line being discussed and include at least 1 line of context before it and 1 after it. For a comment about lines 5-6, the link covers lines 4 through 7.
5. **Write the range.** The format is `L[start]-L[end]`, as in `package.json#L10-L15`.

The finished link has this general shape:

```
https://github.com/<owner>/<repo>/blob/<full git sha>/<file path>#L[start]-L[end]
```